An executive assistant keeps a sales director's call records current. Her screen holds a dozen tabs, and she isn't sure which of them Claude can reach when a job needs both the calendar and the CRM.

For workflows across several apps, Claude in Chrome (available to all paid plan users) relies on its tab group. She drags the Google Calendar tab and the Salesforce tab into Claude's tab group, which highlights the tabs that Claude can access. With both inside, Claude can read calendar attendees and look up Salesforce contacts simultaneously, with no tab switching. She needs to be logged into both sites in Chrome, and Claude asks for permission before visiting new sites.